Yuki wanted her code-audit agent to work at the `max` effort level. The setting worked when the program ran, but the TypeScript compiler rejected the value, so she left a type cast in the code with a comment apologizing for it.

That cast can go. In version 0.3.214 of the Claude Agent SDK for TypeScript, the TypeScript type of `applyFlagSettings({effortLevel})` began accepting `'max'`. The runtime already supported the value, so the release changed only the type. After upgrading to 0.3.214 or later, Yuki can pass the value directly, and it type-checks:

```ts
applyFlagSettings({ effortLevel: 'max' })
```

If the compiler still rejects `'max'` in this call, she should check whether the project has a version older than 0.3.214 installed.